Bundling several cache warm-up calls into one bulk submission might look efficient for a service with a few large system prompts, but the Claude API turns it down. Each warm-up relies on `max_tokens: 0` to fill the prompt cache without generating output, and that value yields an `invalid_request_error` inside a Message Batches request. The warm-ups have to go out as individual requests. Pre-warming is also aimed at user-visible latency in chat, voice or interactive products, not at background jobs.